Noor is a machine learning engineer who uses Claude Code from its panel in VS Code. Since her company moved Claude Code management to the Enterprise Admin Console, that panel stays on its sign-in screen. Her company sends model requests through a gateway.

When the organization uses a gateway and the VS Code panel stays on its sign-in screen, the fix is to update the VS Code extension to version 2.1.336 or later. Noor had updated only the `claude` command, which also needs 2.1.336 or later to sign in to the organization, and a later version for in-app Google, Workforce Identity, or Entra ID sign-in. Developers who use the VS Code extension are expected to update it along with the command, so she updates the extension next.